Plan mode in Claude Code is the default starting point for a session in Claude Academy's AI-native SDLC (software development lifecycle) playbook. The engineer opens the session in plan mode and hands Claude the approved `spec.md`, the specification produced in Stage 2: Design. Claude then interviews the engineer about the work, and the two iterate on the plan until the engineer is happy with it.